**Telling Claude Fable 5.1 its real token ceiling**

Suppose a request for a long deliverable at `xhigh` or `max` effort allows 64,000 tokens. Claude Fable 5.1 can be told that number directly, along with two consequences: reasoning, drafting and the reply all draw on that one limit, and running out before the reply ends means a truncated response and a restart for the person. Anthropic's long-output note carries this message. The number must match the request's true `max_tokens` setting and takes the place of the note's `[max_tokens]` placeholder, as in this filled-in fragment:

```text
counts toward a single limit of about 64,000 tokens
```